`prefix_mismatch_behavior` deserves a place in the test suite of every Claude API library, proxy and gateway. With the value `"error"`, a request that fails the prefix check gives the error on every model with preserved thinking. The prefix check tests that the system prompt, tools and messages before a thinking block haven't changed, so this setting reveals rewrites such as moving a `role: "system"` message into the top-level `system` field.